# Sorting exercise: which header does the SDK attach?

Claude Managed Agents is in beta, and the Anthropic SDK picks the beta header for a call from the namespace that the call lives in. Sort each task under `managed-agents-2026-04-01` or `agent-memory-2026-07-22` before reading the answers.

1. Creating an agent, the stored config holding model, system prompt and tools.
2. Any call under `client.beta.vaults.*`.
3. Any call under `client.beta.deployment_runs.*`.
4. Any call under `client.beta.memory_stores.*`.
5. Attaching a memory store to a session.

**Answers**

1. `managed-agents-2026-04-01`. The SDK applies it to the `agents`, `environments`, `sessions`, `vaults`, `deployments` and `deployment_runs` namespaces under `client.beta`.
2. `managed-agents-2026-04-01`. Neither Vaults nor Credentials has a header of its own.
3. `managed-agents-2026-04-01` again. Deployments share it too, and the SDK sets it on `client.beta.deployments.*` as well as on the runs namespace.
4. `agent-memory-2026-07-22`, set by the SDK. Adding `managed-agents-2026-04-01` here is a mistake, since a memory store request holding both values gets a 400.
5. `managed-agents-2026-04-01`. The task mentions a memory store, yet attaching one is a session call. The memory header applies to the memory store endpoints.

**The pattern.** Four of the five tasks land in the same pile because `managed-agents-2026-04-01` covers eleven features: Agents, Environments, Sessions, Events, Session Resources, Session Threads, Outcomes, Multiagent, Vaults, Credentials and Deployments. Memory Stores is absent from that list. Task 5 is the one most easily missorted, and the question that settles it is which kind of call is being made: a session call or a memory store call.